**Using `ant apply` to change an agent's model**

With `ant apply`, a Claude Managed Agents (beta) agent is managed from a file, and that file is where a model change belongs. Write the new `model` object there: the new model's ID together with each setting you chose, such as `effort` or `inference_geo`. Updating the same agent by any other route, for example a `client.beta.agents.update()` call from the Python SDK, has a consequence for this workflow. The next time you run `ant apply`, it refuses to run.